Claude Code's spinner token count, the live figure on the line beside the spinner, measures only what the current turn generates. That includes the text Claude streams back, its tool calls, its thinking, and the output of subagents running in the foreground. Whatever Claude Code sends to the model is excluded, so your prompt, the conversation history, and the rest of your context have no effect on the number.